A thriller-writing app on the Claude API scores zero on a fifth of its eval cases, and the developer is ready to rewrite the plotting prompt. A skim of those cases shows that some were declined, some hit an error before any text came back, some ran out of time, and only some were weak scenes.

What fits here is a failure taxonomy, part of the final report in `/claude-api hillclimb`, the workflow that improves an app against a fixed eval. It splits zero scores into four counts:

- refusals
- harness or serving errors
- timeouts
- genuine capability misses

The taxonomy belongs in the report whenever zeros have mixed causes, because a single overall rate hides the mix. With the counts separated, the developer can see how many of the zeros reflect scenes that the model attempted and got wrong.